**Q: I'm modeling the types in the Claude API's beta Files API and have reached `BetaFileScope`. What fields does it carry, and what goes in them?**

The `BetaFileScope` object has two fields, `type` and `id`:

```
BetaFileScope object
  type: "session"
  id: string
```

The `type` field gives the type of scope, and its value is `"session"`. The `id` field is a string that holds the ID of the scoping resource, such as the session ID. Read together, `type` says what kind of scope a `BetaFileScope` describes, and `id` identifies the specific resource that provides the scope. With `type` set to `"session"`, the session ID is the kind of value that `id` holds.